A general counsel at a regional hospital supplier is deciding whether to let her junior staff use an AI assistant on incoming agreements. Before she agrees, she wants to know what happens first, and in what order, once someone hands it a document.

In the review-contract skill, part of Anthropic's Legal Productivity Plugin (repository anthropics/knowledge-work-plugins), the workflow opens with four steps in a fixed sequence. Step 1 is to accept the contract. Step 2 is to gather context from the user. Step 3 is to load the organization's playbook, its record of standard contract positions. Step 4 is the clause-by-clause analysis.

The analysis therefore comes only after Claude has asked about the deal and looked for the playbook, which is what each clause is measured against.